**Reviewing a colleague's eval harness for our Claude app: the expected outputs are sent along with each task, labelled "grader use only, ignore". Approve it?**

Send it back. Ground truth, meaning the reference answers, rubrics and expected outputs that an eval scores against, belongs in the grader and nowhere else. The Claude model under test should have no route to it from its context.

A label like that one, or a prompt line such as "don't look at the answers", is a request, and a request is not a defense. The isolation has to be structural: the harness should give the model the task alone, collect its output, and let the grader compare that output with answers the model cannot reach.